Claude Code ZDR, meaning zero data retention for Claude Code, can be in use at the same time as customer-managed encryption keys (CMEK) in a Claude Enterprise organization. A separate rule says that CMEK and legacy zero data retention (Legacy ZDR) can't share a workspace. That rule belongs to Claude Platform and doesn't stop a Claude Enterprise organization from using this pairing.